A university's course catalog reaches Claude Enterprise through an MCP tunnel installed with Helm. Setup needs another run, and the administrator can't decide between uninstalling and upgrading. The release's state decides it.

**Failed first install:** check the history. If it shows only a failed revision 1, uninstall, which keeps the `mcp-tunnel` Secret, and install the chart again.

```bash
helm history mcp-tunnel -n mcp-tunnel
helm uninstall mcp-tunnel -n mcp-tunnel
```

**Failed upgrade:** keep the release installed and repeat the same `helm upgrade`.

**Anything else:** keep the release installed and apply the change. If you use your own certificate authority (CA), add `--set setup.force=true` after `-f values.yaml` so that setup runs.

Setup doesn't run with your own server certificate. Research preview tunnels need release 3.0.0 or later for these steps.